# Worked example: a deferred web fetch across two Claude API responses

Suppose a Claude API request for `claude-opus-5-6` enables `web_fetch`, a server tool that Anthropic runs, and `run_command`, a client tool that your own code runs. Claude calls both directly in one group of parallel calls. The first response has `stop_reason: "tool_use"` and contains a `server_tool_use` block with id `srvtoolu_01HxbWnMRmbWyMfUtJKC45rA`, a client `tool_use` block, and no fetch result.

You run the command and send back its `tool_result`. The second response looks like this:

```json
{
  "stop_reason": "end_turn",
  "content": [
    {
      "type": "web_fetch_tool_result",
      "tool_use_id": "srvtoolu_01HxbWnMRmbWyMfUtJKC45rA",
      "content": {
        "type": "web_fetch_result",
        "url": "https://example.com/article",
        "content": {
          "type": "document",
          "source": {
            "type": "text",
            "media_type": "text/plain",
            "data": "Full text content of the article..."
          }
        }
      }
    },
    {
      "type": "text",
      "text": "The article argues that... and your machine is running Linux..."
    }
  ]
}
```

The deferred fetch's result is the first block. Claude's newly generated text comes after it, and the response carries a fresh stop reason, here `end_turn`. Within the result, a `web_fetch_result` object holds the `url` and a `document`, and the page text is the `data` of the document's `text/plain` source.

The second response does not repeat the `server_tool_use` block. What links the call to its result is `tool_use_id`, which equals the `srvtoolu_` id from the first response. Position in a `content` array does not determine the pairing.

For any later request, `messages` must carry the full exchange in order: the original user message, the first response as an `assistant` message, the user message of `tool_result` blocks, and the second response as another `assistant` message. Any other tool-use exchange is accumulated the same way.